**Briefing: Where the Three Dimensions Appear in a Science Lesson Plan**

Science lessons built with the `k12-lesson-plan-creation` skill, published in Anthropic's GitHub repository anthropics/k12-teacher-skills, are organized around three dimensions of learning: the Science and Engineering Practice (SEP), the Disciplinary Core Idea (DCI) and the Crosscutting Concept (CCC). The skill's file `references/science.md` ties the lesson to a standard and then keeps the dimensions visible in three places.

**The standard.** In `lesson.json`, the file that holds the lesson's content, `shared.subject` is `"Science"`. The Performance Expectation, a standard identified by a code such as `MS-LS2-3`, goes into `shared.standard_code` and `shared.standard_text` verbatim.

**The learning targets.** Each dimension receives a bullet of its own, for three separate bullets in total. The label on each bullet is the full name of the dimension: Science and Engineering Practice, Disciplinary Core Idea or Crosscutting Concept.

**The observation template.** A look-for names a specific student behavior that the teacher watches for. In the template, every look-for begins with its dimension as a prefix, which lets the teacher see which of the three is under observation.

**The exit ticket.** The dimensions that the targets list separately come together in the lesson's closing task. The ticket is a single item, and answering it requires students to apply that day's DCI by means of an SEP and the lesson's CCC.